**Q: I upgraded the Claude Agent SDK for TypeScript and now `query()` refuses to start over one of my options. The agent object has a BigInt field. Is this a bug?**

It is intentional. Version 0.3.327 of the Claude Agent SDK for TypeScript made a breaking change: `query()`, `startup()` and `prewarm()` began refusing options that can't be sent to Claude Code. An agent with a BigInt field is one such case, and an agent with a circular field, one that refers back to itself, is another. The refusal names the option at fault, and the remedy is to fix that option. In your case, that means removing the BigInt from the agent or replacing it with a value that can be sent. Calling `startup()` or `prewarm()` instead won't help, because all three functions refuse the same options.